**Q: Advisor in the computer-use-best-practices demo: on by default? What does it do?**

It's off by default: `enable_advisor_tool` is `false` in the computer-use-best-practices reference implementation (anthropics/claude-quickstarts). Turning it on enables a server-side advisor, a second model that the executor model, the one carrying out the task, can consult mid-generation. The `advisor_model` setting names the model that is consulted, and it is Opus by default. One way to enable the advisor is a TOML file that `CU_CONFIG` points at:

```toml
enable_advisor_tool = true
```

The README describes the advisor tool as a first-party-only beta feature. Enabling it while `provider` is anything other than `"anthropic"` makes the demo raise a `ValueError` at startup.